A transport planner keeps losing the room at public meetings. Each time she cites traffic data, her opponent tells a moving story about one family, and her return to the numbers comes across as cold.

Claude can simulate the rhetorical tactics that opponents use to derail arguments, including emotional appeals, false equivalencies and moving goalposts. It can then show how to redirect without appearing defensive or dismissive. She describes the pattern and asks Claude to play it out:

"My opponent tends to pivot to emotional stories when data doesn't support their position. Practice that scenario—when I present evidence, respond with an emotional anecdote that sounds compelling. Then show me how to acknowledge the story while returning to the actual question without seeming cold."